**Where 2,145 comes from for an A4 scan sent to Claude**

Lay a grid of 28×28 pixel squares over a 1075×1520 px image, the size of an A4 sheet scanned at 130 DPI. Covering the width takes 39 columns, because 1075 / 28 is about 38.4 and the leftover strip needs its own column. Covering the height takes 55 rows, since 1520 / 28 is about 54.3. Multiplying gives 2,145 squares. Claude counts each square as one visual token, the unit of a model's image budget, and the rule is written `⌈width / 28⌉ × ⌈height / 28⌉`.